A communications director maintains a forty-page editorial style guide. To get Slack drafts from @Claude to match it, his intern has begun summarizing it chapter by chapter and saving each summary with a "remember for this channel" message.

That is the wrong home for a document of this size. In Claude Tag, those messages write to channel memory, where entries should be short because long ones crowd out everything else. For a full style guide there are two better options: link the document in the Slack channel, or store it in a connected tool that Claude can read. Google Drive, Notion and Confluence are examples of knowledge and docs connections.

The intern can send `@Claude what can you access from this channel?` to see what is connected, and an admin can add a missing connection. Memory then stays free for brief tone and terminology rules.